**How do I move my coordinating agent onto version 3 of its security subagent? I edited the coordinator's system prompt yesterday and it's still on the older version.**

That edit left the pin in place. In Claude Managed Agents (beta), when an update to the delegating agent doesn't send the `predefined_agents` list, the versions that are already pinned stay as they are. To switch, update the coordinating agent so that its `subagents.predefined_agents` list references the version you want, with an entry like this:

```json
{ "type": "agent", "id": "agent_01J8XkN5uT3vHpLqRfWdY2", "version": 3 }
```

An entry without `version` is pinned to the referenced agent's latest version when an update sends the list. This list is part of the `multiagent_20261001` type, which is unavailable on Amazon Bedrock.